**I'm copying header boilerplate from an older script of mine to update our Google Cloud project's data controls through the Claude API. What API version and content type should the request carry?**

Check the version line before you reuse that boilerplate. Anthropic's example for the beta Update Google-Managed Project Data Controls endpoint sets `anthropic-version` to `2026-10-21` and declares a JSON body with `Content-Type: application/json`:

```bash
-H 'Content-Type: application/json' \
-H 'anthropic-version: 2026-10-21'
```

The `anthropic-version` header is listed as optional for this endpoint, but the example includes it with that value. The same request also carries `anthropic-beta: google-managed-data-controls-2026-09-01` and a bearer credential in `Authorization`. All of these go on a POST to `/v1/organizations/providers/google/projects/{project_number}/data_controls`.